**We'd switch prompts for a 5-point gain, and we know we'll be hill-climbing. How does that affect the size of our Claude app's eval?**

That 5-point figure becomes a sizing target. When you know in advance that you will hill-climb (run repeated rounds of changes to raise the score), size the set against the change to be detected as well as against what a person can review. Compute the pass-rate's noise floor, about `1/sqrt(n·reps)` for n cases and reps repetitions per case, and put it next to the improvement you would act on. At 25 cases and 2 reps the noise is about ±14 points, far above 5. Budget cases and reps now, because discovering after several paid rounds that the eval couldn't have seen the win is the expensive way to learn it.